**Questions and answers on the product-legal `is-this-a-problem` skill**

The answers below concern the quick legal triage skill in the product-legal plugin of Anthropic's anthropics/claude-for-legal repository.

*Does an in-house lawyer have to pick a matter first?*
Not by default. Matter workspaces, which keep context and outputs separate for each matter, are disabled by default for in-house users, and the skill then uses practice-level context. Where they are enabled with no active matter, Claude is told to ask the user to say `practice-level` or to run:

```
/product-legal:matter-workspace switch <slug>
```

*Where do matter outputs go, and can matters see each other?*
They are written to `~/.claude/plugins/config/claude-for-legal/product-legal/matters/<matter-slug>/`. Reading another matter's files is forbidden unless `Cross-matter context` is `on`.

*Why would a pricing experiment be flagged?*
According to the skill's trap table, an A/B test of a pricing page can produce differential pricing by segment, which can implicate consumer-protection and anti-discrimination regimes. The catch is: "Are both arms seeing the same price for the same thing? How are users assigned to arms?"

*What is the concern with auto-enrollment?*
Turning a new feature on by default for users who previously opted out can implicate consent and consumer-protection rules, so Claude is to ask whether existing preferences are respected.

*Is training on data the company already holds automatically fine?*
The skill treats it as a trap, because usage rights tied to the original collection purpose may not extend to training. It asks: "What did we tell users when we collected it? What jurisdictions are the users in?"

*Is fine-tuning handled the same way?*
It has its own entry. "We're just fine-tuning on our data" is said to change training data rights, output IP and vendor obligations, and it is routed to `/ai-governance-legal:vendor-ai-review`.